# Architecture review minutes: Resumable Messages for a coding agent

**Proposal.** Enable Resumable Messages (beta, header `resumption-2026-10-08`) for an agent that runs client tools on claude-sonnet-5-5 through Amazon Bedrock (bedrock-runtime).

**Item 1: platform.** The bedrock-runtime option supports the feature by way of InvokeModel and not Converse, so the agent must call InvokeModel. AWS GovCloud is excluded there and on Amazon Bedrock as well. The other platforms in the beta are the Claude API, Claude Platform on AWS, Microsoft Foundry, and Claude Models on Google Cloud in its Anthropic managed and Google managed forms.

**Item 2: model.** claude-sonnet-5-5 qualifies, alongside claude-sonnet-5 and claude-sonnet-5-6. If the team switches families, the supported choices are claude-haiku-5-5; claude-opus-4-8, claude-opus-5, claude-opus-5-5 and claude-opus-5-6; claude-fable-5, claude-fable-5-1 and claude-fable-5-2; and claude-mythos-5, claude-mythos-5-1 and claude-mythos-5-2.

**Item 3: empty output.** The agent reads `content[0]` without a check. A response that stops at `max_tokens` or the server timeout lists nothing but finished blocks in `content`, and when no block finished, the list has no items.

**Item 4: tool execution.** The agent runs any tool call that it finds. For a response without an `available` resumption token, the stop reason has to govern this:

- At `tool_use`, the response's `content` joins the turn's `assistant` message, and tool handling accounts for calls in earlier responses too.
- At `refusal`, the response's tool calls aren't run.
- At `schema_enforcement_failed`, a rare outcome, the response is discarded and its tool calls aren't run.

**Actions.** Confirm InvokeModel use, guard the `content[0]` read, and move tool execution behind a `stop_reason` branch.